"Our file-editing agent never sees the internet, so can it run without any checks?" asks a developer whose museum app refreshes exhibit descriptions from web research.

The app uses the three-agent split in Claude Managed Agents (beta): a lead assigns tasks, a fetcher reads the web, and a writer holds the tools that write files, run commands, or change records. The writer has no web tools, yet web text can still reach it. The fetcher's results come from untrusted pages, and the lead can forward that text in a task. For that reason, set each writer tool's `permission_policy` to `auto` or `always_ask`. With `always_ask`, a person approves each call. In Python:

```python
tools = [
    {
        "type": "agent_toolset_20260401",
        "default_config": {
            "enabled": False,
            "permission_policy": {"type": "always_ask"},
        },
        "configs": [
            {"name": "write", "enabled": True, "permission_policy": {"type": "auto"}},
            {"name": "edit", "enabled": True, "permission_policy": {"type": "auto"}},
            {"name": "bash", "enabled": True, "permission_policy": {"type": "always_ask"}},
        ],
    },
]
```